A craft brewery's developer wants brewers to ask Claude about fermentation readings and get exact figures back. Her workaround copies the Python that Claude writes onto her own server, runs it, and pastes the output into the next message.

The code execution tool on the Claude API removes that loop. It lets Claude run Bash commands and create, view and edit files, including code files, inside a secure, sandboxed container. Claude can analyze data, build visualizations, perform complex calculations, run system commands and process uploaded files, all within the API conversation. With the Python SDK, one entry in `tools` turns it on:

```python
client = anthropic.Anthropic()

response = client.messages.create(
    model="claude-opus-5-6",
    max_tokens=4096,
    messages=[{"role": "user", "content": "Use the code execution tool to find the mean and standard deviation of [1.052, 1.041, 1.030, 1.018, 1.012]"}],
    tools=[{"type": "code_execution_20250825", "name": "code_execution"}],
)
```